`type`, `name` and `max_uses` are the three fields of the web search tool in Anthropic's example of a streaming Claude Messages API request, which uses Claude Opus 5.6. The `type` is `web_search_20250305`, the `name` is `web_search`, and `max_uses` is the number 5. In Python the definition is a dictionary placed inside the request's `tools` list:

```python
tools=[{"type": "web_search_20250305", "name": "web_search", "max_uses": 5}]
```